**Q: We got the CVP approval email for our Claude Enterprise plan, but nothing seems different. My friend on Max said it just started working. What's going on?**

You're both seeing expected behavior. On most products, approval for Anthropic's Cyber Verification Program (CVP) doesn't turn access on, and an admin has to assign the program first. On Enterprise plans, the program is assigned to a custom role. In Claude Console (API), it is assigned to a workspace.

Pro, Max, Ultra, and Team plans are the exception: access turns on automatically with nothing to configure, which explains your friend's experience. On Team plans, that automatic access applies to every user. For your Enterprise plan, ask an Owner or Primary Owner to assign CVP to a custom role.